**Zoom RTMS socket keeps closing on me. What's msg_type 12?**

It is the keep-alive message, and you have to answer it. The zoom-rtms skill from the partner-built Zoom Plugin states that heartbeats are mandatory in Zoom Realtime Media Streams (RTMS): whenever your client receives msg_type 12, it must reply with msg_type 13. A client that fails to respond has its connection closed. RTMS runs two WebSockets, a signaling connection for control and a media connection for data, and the same receive-12, send-13 pattern applies on both. If you answer heartbeats only on the signaling side, the media connection is still subject to being closed.